**`truncatedByTokenCap` and `notText` on text reads (TypeScript Agent SDK)**

`truncatedByTokenCap` and `notText` are optional fields of `file` in the `"text"` variant of `FileReadOutput`, the `Read` tool's result in the TypeScript Agent SDK. `truncatedByTokenCap` is true when a whole-file read was auto-paginated because it exceeded the token cap, which makes `content` a partial first page. `notText` says why the Edit tool would refuse the file.

```typescript
type TextRead = {
  type: "text";
  file: {
    // other fields omitted
    content: string;
    truncatedByTokenCap?: boolean;
    notText?: "utf16be" | "utf32le" | "not_utf8" | "nul" | "utf16le_odd_length";
  };
};
```